**I'm new to Claude Managed Agents and one of my sessions did something odd. Do I have to write an event parser just to see what happened?**

No. Start with the session viewer in the Console, which lets you inspect and debug a session without writing any code. In the Console sidebar, open **Managed Agents** and then **Sessions**.

It's the recommended first stop for debugging, ahead of parsing the event stream yourself, and it offers a session list, a transcript and an Inspector side panel. Access is restricted: only Developers and Admins can use the viewer. If a teammate can't reach it, check whether they hold one of those two roles.